Luis builds a mobile app for building inspectors, who record voice notes on site. The app sends each recording to his server, and he needs to pass that recording on to Zoom for transcription.

The Zoom plugin's Fast Mode Node Example handles this with a `POST /transcribe` route. It accepts the upload through `multer` with memory storage and `upload.single('file')`, so the bytes are available as `req.file.buffer`. When a file is present, the route forwards it to Zoom Scribe as multipart `FormData` with two fields. The `file` field is a Blob made from the buffer and carries the original filename. The `config` field holds the transcription settings object, JSON-stringified.

```js
const upload = multer({ storage: multer.memoryStorage() });

// inside app.post('/transcribe', upload.single('file'), ...) when req.file is set
const form = new FormData();
form.append('file', new Blob([new Uint8Array(req.file.buffer)]), req.file.originalname);
form.append('config', JSON.stringify(config));
```

Luis's app must name its upload field `file` to match.